**Q: Hostname checks out, route checks out, still `IP validation failed` from the proxy. Claude Enterprise MCP tunnel on Helm. Next step?**

Find out which address the MCP server's hostname resolves to. On Helm, run the lookup from a pod in the cluster. On other installs, run it on the proxy's host. Substitute your server's hostname:

```bash
dig +short docs-mcp.example.corp
```

Then decide whether the returned address is legitimate for that server. If it is, allow another address range so that the proxy accepts it. If it isn't, don't add the range. Either way, leave IP validation turned on: the only exception to make is an additional range for an address that you've confirmed is legitimate.